**Sorting key permissions by route**

A parking-garage operator holds the bucket and encryption key for a Claude-based permit assistant. Its developer wants to document whether Anthropic's roles can use the key directly or only while handling objects in the bucket service.

In the CloudFormation template for a customer-held Amazon S3 bucket under Enterprise Frontier Safeguards (EFS) on Claude Platform, the verify, transcripts and review roles share this statement on the KMS key `RetentionKey`:

```yaml
- Sid: EncryptAndDecryptThroughS3
  Effect: Allow
  Action: ["kms:GenerateDataKey", "kms:Decrypt"]
  Resource: {"Fn::GetAtt": [RetentionKey, Arn]}
  Condition:
    StringEquals:
      kms:ViaService: {"Fn::Sub": "s3.${AWS::Region}.${AWS::URLSuffix}"}
```

The `kms:ViaService` condition confines both actions to requests made through S3 in the stack's region. One extra line belongs to the verify role alone among the three: its `DescribeBucketKey` statement allows `kms:DescribeKey`.